# Troubleshooting the event stream in the Chat SDK × Managed Agents quickstart

The bridge in `src/managed-agents.ts` of the `managed-agents/chat-sdk` quickstart (`anthropics/claude-quickstarts`) reads a Claude Managed Agents session's events and forwards replies to a browser chat. Two symptoms trace back to how that stream behaves.

## Symptom: the start of a turn is missing

Check the order of calls. A session stream delivers only the events emitted after it opens, so sending first can lose the opening events of the turn. The quickstart uses this order:

1. `events.stream()`
2. `events.send()`

## Symptom: replies arrive whole instead of token by token

Token previews are requested with one query param on the stream:

```ts
event_deltas: ["agent.message"]
```

On the client side, `@anthropic-ai/sdk` (1.0 or later in this quickstart) sends `event_deltas` and includes the `accumulateManagedAgentsEvent` helper. Both fall under the standard `managed-agents-2026-04-01` beta header, which the SDK attaches without being asked.

The other condition is the organization. The quickstart's `skill.md` reports that the streaming feature was still being enabled per organization while the 2026-07-01 update rolled out. An organization without the gate sees this pattern:

- Everything works, but nothing streams.
- `event_deltas` is ignored silently.
- `event_start`, the event that announces the id a buffered `agent.message` will carry, never arrives.
- Each reply posts in one piece.

In the words of `skill.md`: "That is the org, not your code."